**Q: Are Claude Enterprise plugin marketplaces always company-wide? And how do plugins get into one?**

Not always. A marketplace is a container of plugins with two properties, an owner and a source. The organization owns its marketplaces, and each member can also have personal marketplaces.

The source tells you how plugins arrive:

- `manual`: plugins are uploaded. Uploads happen in claude.ai or, for an organization marketplace only, through the Plugins API.
- `github`, `gitlab` or `public_git`: plugins are synchronized from a Git repository that the owner connected.

A member's personal `manual` marketplace is therefore filled through claude.ai, not through the Plugins API. A Git-synchronized marketplace accepts no uploads at all, so you change its repository instead.